US inference for a new agent takes a single Python call in the Claude Managed Agents beta. Instead of a model ID string, the call passes a dictionary holding both the ID and the geo value `"us"`. The method is `client.beta.agents.create`, and the dictionary key is `inference_geo`:

```python
agent = client.beta.agents.create(
    name="Geo-pinned assistant",
    model={"id": "claude-opus-5-6", "inference_geo": "us"},
    system="You are a helpful assistant.",
)
```

No second request is needed to see the result. The returned agent includes the pin in its `model` object, so reading `agent.model.inference_geo` shows the geo.